**Checking whether extraction is good enough**

Knowing how well Claude extracts entities and relations calls for numbers: precision and recall computed against a gold set of correct answers. Choosing a model calls for weighing cost against quality, in this case between Haiku (`claude-haiku-5-5`) and Sonnet (`claude-sonnet-5-5`). Both the measurement and the model tradeoff are among the skills taught in Anthropic's Claude Cookbook guide "Knowledge graph construction with Claude", published March 23, 2026.